Curating a dataset is the second step in fine-tuning Claude for legal summarization, where fine-tuning means training the model on custom data (currently possible only through Amazon Bedrock). The dataset is compiled from the problematic examples you have already identified, that is, the cases in which Claude's summaries were inadequate. It should contain two things: the original legal documents and your corrected summaries of them. Including both ensures that Claude learns the behavior you want.